**Ending a Claude Tag Bundle's attachment to Slack**

To take a Claude Tag Bundle off a Slack channel or a Slack workspace, send a `DELETE` request for its Bundle Target, the record of that attachment:

```
DELETE /v1/organizations/claude_tag/bundles/{bundle_id}/targets/{target_id}
```

Sending the same request again after the attachment has been removed produces a 404 response. The call works for both kinds of target, channels and workspaces. Within Anthropic's beta Organization API, the operation goes by the name Detach Bundle.